**An agent says nothing between its tool calls**

Users watching a Claude API agent may see one tool call after another with no commentary in between. The notes aren't necessarily missing. On Claude models that write such notes, they are delivered as thinking blocks, and by default those blocks contain no text, which leaves the interface with nothing to display. To bring the commentary into view, show the feature known as progress updates.